How much output room does a season summary need? The developer of a farm irrigation planner guessed a small number, and the Claude API kept returning empty `content` with `stop_reason: "max_tokens"`.

That response means on-demand compaction (beta `compact-2026-09-04`) cut the summary off, in which case no `compaction` block is returned at all. The recommended `max_tokens` for a compaction request is 16,000 or more:

```json
"max_tokens": 16000,
"compaction": {"type": "summarize"}
```

Streamed requests at the higher effort levels have larger recommendations. At `xhigh` effort the figure is 64,000, and at `max` effort it is the model's output limit.

The planner can choose the value from those settings: 16,000 or more as the baseline, raised when it streams at `xhigh` or `max`. After a cut-off, it resends the same request with more room.